**An old truncation handler after a beta is switched on**

A service has long handled `max_tokens` stops on the Claude Messages API by gathering the text so far and sending a follow-up that asks Claude to continue. After a beta feature is enabled on its requests, that handler is no longer safe: the block that was unfinished at the cutoff is omitted from `content`, so text can be lost. The feature is Resumable Messages, and the service should resume the turn through its own procedure rather than the follow-up prompt.